**Q: I've handled terminations for years, and I'd expect weak paperwork to count as a red flag alongside things like whistleblowing. Does Anthropic's termination-review skill treat it that way?**

Yes. The termination-review skill in the employment-legal plugin (claude-for-legal repository) lists thin documentation among the high-risk flags in the brief it prepares for a non-lawyer to take to an attorney. The brief names seven flags: recent complaint, protected leave, protected class plus timing, whistleblower, thin documentation, comparator, and contract or handbook promise. Each flag that the review surfaced is reported with detail. The skill's workflow also says that if any high-risk flag fires, the matter is escalated according to the configured escalation table and does not proceed without sign-off.